`startVideo()` on the `IZoomVideoSDKVideoHelper` is a required call after `setExternalVideoSource()` in the Zoom Video SDK for Windows. It triggers `onStartSend`, the callback on the custom `IZoomVideoSDKVideoSource` in which the Send Raw Video example launches its frame-sending thread. That example, part of the partner-built Zoom plugin in anthropics/knowledge-work-plugins, lists leaving out `startVideo()` as the cause of the issue it titles "Video Not Showing".

```cpp
videoHelper->setExternalVideoSource(source);
videoHelper->startVideo();  // Required!
```